**Q: My MCP server asks the client's LLM for completions. Can I also give the model some tools to call?**

Yes. In Model Context Protocol (MCP) sampling, where a server requests LLM generation through the client, you add a `tools` array to the params of your `sampling/createMessage` request, plus an optional `toolChoice` object. The client has to declare tool support first, and servers MUST NOT send tool-enabled sampling requests to a client that has not declared this capability:

```json
{
  "_meta": {
    "io.modelcontextprotocol/clientCapabilities": {
      "sampling": { "tools": {} }
    }
  }
}
```

A plain `"sampling": {}` declaration covers basic sampling only. Sampling is deprecated as of protocol version `2026-07-28`: new implementations SHOULD NOT adopt it, and existing ones SHOULD migrate to integrating directly with LLM provider APIs.